Reporting to his director, security engineer Hamza wants to sort his company's Claude Enterprise settings into those that are fine, those that need fixing and those nobody has verified. His draft treats everything that isn't a pass as a failure, which overstates the problem.

The security center ("Security posture" in Organization settings) makes finer distinctions. It compares settings with Anthropic's recommended configuration and gives each control one of four statuses:

- **Passed**: the value matches the recommendation.
- **Failed**: the value doesn't match; the page explains why it matters and where to change it.
- **Not attested**: a person needs to confirm it.
- **Shown for information**: the value is reported without being judged.

Hamza can therefore list Failed controls as mismatches, assign Not attested controls to someone for confirmation, and leave Shown for information controls out of the pass-or-fail count.